Before handing a student's thesis chapter to Claude for visible, reviewable edits, a professor wants to know the whole procedure from start to finish. The docx skill, an example skill in Anthropic's November 2025 article "How to create Skills: Key steps, limitations, and examples", requires its redlining workflow (editing through tracked changes) for academic documents, and that workflow has six steps. Claude first gets a markdown representation of the document with pandoc. Second, it identifies all needed changes and groups them into batches. Third, it reads the documentation file `ooxml.md` in full and unpacks the document. Fourth, it implements the changes in batches of 3-10. Fifth, it packs the directory back into a .docx. The sixth step is a final verification that every change was applied and no unintended change was introduced.